A DevOps engineer prefers to do everything from a terminal. He needs to open a conversation with an agent that has persistent notes attached, keep its identifier in a shell variable, and send it a message.

Anthropic's "Agents that remember" workshop does this for Claude Managed Agents with the preview `ant` CLI in two commands. The first creates a session with a memory store resource, asks for JSON output and extracts the ID with `jq`. The second sends a `user.message` event to that session:

```bash
SES_D=$(ant beta:sessions create --agent "$AGENT" --environment-id "$ENV" \
  --title "Recall test (with memory)" \
  --resource "$MEM_RESOURCE" --format json | jq -r .id)

ant beta:sessions:events send --session-id "$SES_D" \
  --event '{"type":"user.message","content":[{"type":"text","text":"What features did they announce at the CMA talk? Give me the go link for my notes."}]}'
```

`$AGENT` and `$ENV` come from the workshop's bootstrap script, which requires being opted into the research preview. `$MEM_RESOURCE` holds the JSON that names the memory store.